A newly hired crypto accountant opens Claude Code with the TRES Finance plugin and types, "what can I configure?" She needs an answer that reflects what her system really offers, with option names spelled correctly.

The tres-settings-management skill tells Claude not to rely on hardcoded field lists. It directs Claude to the TRES MCP `introspect` tool, which discovers the available fields and their types dynamically from the schema. The skill names two moments to introspect first: when a user asks "what can I configure?", and when a field name or enum values need verifying. An enum is a field with a fixed set of allowed values, such as `FIFO` for `costBasisStrategy`.

For her question about what can be changed, the writable settings come from these calls, which include descriptions:

```
introspect("setOrganizationSettings")
introspect("setPlatformSettings")
```